Friday's ticket at a museum audio-guide company bundles everything together: install the newest self-hosted Claude Managed Agents release, bump the Google Kubernetes Engine (GKE) cluster from 1.35, and convert the sandboxes, all in one afternoon.

On a cluster earlier than 1.36.3-gke.1767000, that ticket should become two. The release upgrade is finished first. The move from the Agent Sandbox add-on's `v1alpha1` API to `v1beta1` comes later, once the team is sure that it will keep the new release.

The gap protects the way back. The move's first step upgrades the cluster to 1.36.3-gke.1767000 or a later 1.36 version, GKE can't return to 1.35, and a rollback to release 0.16.0 or earlier needs 1.35. In the meantime, the team holds GKE's automatic upgrades with a maintenance exclusion and completes the move before it ends. Clusters on 1.36.3-gke.1767000 or later follow a different order.